Claude Opus 5.5 is the first Anthropic model that Factory, a maker of AI coding agents for the enterprise, would default to at medium effort. On Factory's internal evals, Opus 5.5 at medium effort matched Claude Opus 5 at high effort and used 20 to 25% fewer output tokens. Effort sets how much a model reasons before answering, and Factory's default had historically been a high setting.